A rejected request to raise a usage credit spend limit leaves a record in the Claude Compliance API feed (`GET /v1/compliance/activities`) with no monetary figure and no spend limit ID: `amount` and `spend_limit_id` exist on the approval event but not on the denial. What the denial can carry is `requester_user_id` and the denied request's tagged ID in `spend_limit_increase_request_id`, both optional. The `type` of such a record is `extra_usage_spend_limit_increase_request_denied`.